An appellate clerk at a small firm reads a sentence claiming that a precedent establishes three separate requirements. The case exists and is cited correctly, yet something feels off.

According to the brief-section-drafter skill in Anthropic's claude-for-legal GitHub repository, this is the hardest kind of citation error to catch: partial support, where a cite backs part of a claim but not all of it. The case may hold two of the three requirements and say nothing about the third.

The skill gives a method for finding it during a cite-check. Read the proposition the brief makes. Read what the source actually holds. Then compare the two element by element. For the clerk, that means splitting the sentence into its three requirements and looking for each one in the opinion, rather than stopping once the first match appears.